**Recovering from `Failed to write to <name>'s inbox`**

A failed write to a teammate's inbox in a Claude Code agent team has two remedies. First, ask the sender to resend the message, because contention for the inbox lock is transient and clears on a retry. Second, check the environment: confirm that the disk has free space, and that your user can write to `~/.claude/teams` and the files under it.